"Prompting Claude Opus 5.5" is the Anthropic prompting guide that sets Claude Opus 5.5 against Claude Opus 5. The differences it covers are effort calibration, prompts written for thinking disabled, user-facing progress updates, safeguard refusals, and tools for complex visual inputs. It is the page to read before the general techniques when your model is Claude Opus 5.5.